**Can Cowork prep the review kickoff on a schedule? Laptop's usually closed Monday mornings.**

It can, but the closed laptop is a problem: to use a folder on your computer during a scheduled task, the computer must stay on and awake with the Claude desktop app open.

To create the task in Claude Cowork, ask Claude to set one up or open Scheduled in the sidebar. For example:

```
Set up a scheduled task for every Monday at 9am: if new cycle files are in People/perf-cycle, refresh /manager-review from those files and draft the kickoff note with instructions for managers.
```

When new cycle files are in that folder, Claude drafts an update to /manager-review, your custom review skill, from the latest framework, plus the kickoff note asking every manager to run it.